# Worked example: a Sunday report from a fixed commit

A team uses the `anthropic_beta_deployment` resource of the Anthropic Terraform provider to run an agent every Sunday at 6:30am UTC. The agent should work from one exact version of a GitHub repository and consult a memory store without altering it.

**The schedule.** `schedule.cron.expression` takes five POSIX cron fields: minute, hour, day-of-month, month, day-of-week. Minute 30 and hour 6 come first. Day-of-week ranges over 0-7, with 0 and 7 both standing for Sunday, so `"30 6 * * 0"` and `"30 6 * * 7"` describe the same times. The team also sets `timezone`, which is described as required although the schema groups it with the optional attributes. `"UTC"` is a valid choice, since values are checked against the IANA timezone database.

```terraform
schedule = {
  cron = {
    expression = "30 6 * * 0"
    timezone   = "UTC"
  }
}
```

**The commit.** Inside `resources.github_repository`, the `checkout.commit` object offers one optional String, `sha`. It expects the full commit SHA.

```terraform
checkout = { commit = { sha = "<full-commit-sha>" } }
```

**The memory store.** In `resources.memory_store`, `access` defaults to `"read_write"`, so the team states the other accepted value explicitly. `"read_only"` mounts the store as a read-only filesystem.

```terraform
memory_store = {
  memory_store_id = "memstore_..."
  access          = "read_only"
}
```

**The outcome.** The read-only list `schedule.cron.upcoming_runs_at` shows the coming Sunday occurrences. Each run starts at or shortly after its listed time, because a small per-schedule jitter offsets every fire.